**`--plugin-dir` for trying a Claude Code mod**

The `--plugin-dir` flag starts Claude Code with a local mod, which is a plugin with hook code. Pass it the mod's directory when launching from the shell:

```bash
claude --plugin-dir ./hello-tabs
```

Once the session is running, type the mod's command at the Claude Code prompt. For a mod in `./hello-tabs` that registers a command named `hello-tabs`, that command is `/hello-tabs`.